**A tester pasted a product ID into the chat and asked the Claude for commerce shopping agent to add it. Does the cart take any ID that it's given?**

No. In Claude for commerce, the open-source blueprint for commerce agents on Claude, the shopping agent's cart writes accept only product IDs that a catalog or order tool returned in that session. An ID that a person typed doesn't qualify unless one of those tools has returned it in the current session, and having appeared in an earlier session isn't enough either. A matching rule governs what the agent says: products, prices, availability, and store terms are stated only from tool results in the conversation.